Checking a Claude model for a feature in the Anthropic Python SDK has to allow for a missing value, because the object that holds feature data may be `None` instead of a typed object. A guard comes first for that reason. After it passes, the answer sits in the `.supported` attribute at the end of the feature's path. The field being guarded is `capabilities`, found on model objects from the Claude Models API:

```python
m = client.models.retrieve("claude-opus-4-8")
if caps := m.capabilities:
    print(caps.structured_outputs.supported)
```